A product manager asks Claude a question in her team's Slack channel, and the answer quotes a message from a public channel that Claude was never added to. The results feel noisy, and she asks the Owner to switch the lookup off.

Claude Tag can search public channels by keyword the same way any Slack user can. It can't read a channel's full history unless it has been added there.

No setting turns workspace search off, but an Owner can narrow it. The **Channels Claude can search** setting limits search to channels Claude is in, and changing it needs an Owner.

The reverse problem appears in channels that include guests. Workspace search is unavailable there and no setting enables it, so the same question asked in her shared vendor channel with guests won't draw on search.